Gareth is a freelance systems administrator hired to script role changes for a client's Claude API Workspaces. He has the client's key stored in an environment variable and a JSON payload ready, and he needs to know how to present the key and how to label the payload.

The call he needs is Update Workspace Member, a beta organization endpoint of the Claude API. Anthropic's reference example for it passes the key as a bearer token in the `Authorization` header and declares the body as JSON with `Content-Type`:

```bash
curl https://api.anthropic.com/v1/organizations/workspaces/$WORKSPACE_ID/members/$USER_ID \
    -H 'Content-Type: application/json' \
    -H 'anthropic-version: 2026-10-21' \
    -H "Authorization: Bearer $ANTHROPIC_API_KEY" \
    -d '{"workspace_role": "workspace_user"}'
```

The `Authorization` header uses double quotes so that the shell expands `$ANTHROPIC_API_KEY` into the actual key.